Fatima, a data scientist, uploaded a vendor's skill to Claude and saw it blocked. She can't find any way to override the block herself, so she asks her manager who can.

Under skill and plugin scanning on Claude Enterprise plans, being the uploader isn't enough. An override requires being an Owner or a Primary Owner, or holding a role with the **Libraries** permission set to "Can manage." A person with that permission can choose "Allow anyway" on a skill or plugin that was blocked or warned about, where the option is shown. It appears in Organization settings > Plugins & skills and in the Customize tab. Selecting "Revoke" later undoes the decision. Whoever approves Fatima's skill should do so only after reviewing that version and trusting where it came from.